`managed-agents-2026-04-01` is the beta header for Claude Managed Agents, the beta product that includes permission policies for controlling which agent, MCP, and custom tool calls can run. Four platforms offer the feature, each in beta: the Claude API, Amazon Bedrock, Claude Platform on AWS, and Claude Models on Google Cloud (Anthropic managed). Amazon Bedrock handles some permission policy behavior differently from the others.